Hebbia's platform is powered by Claude, Anthropic's AI model. The platform analyzes vast amounts of complex documents and generates actionable insights from them for knowledge workers. Anthropic's case study of Hebbia singles out finance and law as the fields where the need is particularly acute, because workers there must analyze thousands of dense documents to make critical decisions, and those decisions require multiple steps of reasoning.